Trimming the list of models that developers see in the Claude Code picker is done with `availableModels` in managed settings, the organization's deployed policy. To extend the limit to the default model that Claude Code selects automatically, an administrator adds `enforceAvailableModels` beside it. Placing a ceiling on effort level, across all models or model by model and whichever API provider is in use, takes `maxEffortLevel`.